**Why a home screen message opens Cowork**

A Claude for Government user types a message on the Claude Desktop home screen and lands in a Cowork session, the mode for longer tasks with a local workspace folder, rather than in Chat, the mode for simple conversations. This is expected behavior. On any device capable of running Cowork, it is how the home screen works under the Standard home.